An operations analyst at a shipping company runs a multi-agent reconciliation of invoices from a notebook. Halfway through, the log reports a failure, then activity starts again. She reaches for the stop button, assuming her setup is broken.

She can let it continue. In a Claude Code dynamic workflow, an orchestration script run in the background, a stage can fail mid-run, for example when an agent exhausts its structured-output retries. A failure notification appears, and Claude typically relaunches the workflow. Agents that already completed return cached results, so the retry mostly redoes the failed stage. The cost rises accordingly, so she should expect a higher total.

This Python Agent SDK handler prints the notification as a `[Failed]` line:

```python
if isinstance(msg, TaskNotificationMessage):
    print(f"[{msg.status.capitalize()}] {msg.summary}")
```

Dynamic workflows require Claude Code v2.1.154 or later, and `claude-agent-sdk` 0.2.90 and later bundle a compatible CLI.